**I set the stream idle timeout in Claude Desktop on 3P to 600, so I assume every stalled request dies at exactly ten minutes?**

Not exactly, because `inferenceStreamIdleTimeoutSec`, a Gateway-only key, behaves differently depending on what the gateway sends.

- **Keep-alive pings are arriving** (SSE `ping` events or `:` comment lines): the session waits at least about five minutes, then your 600 seconds on top of that.
- **No pings arrive:** each attempt fails a minute or so after 600 seconds of silence.
- **No response headers arrive:** the attempt fails after 15 minutes at most.

A separate limit applies on the Code tab, where 16 minutes of silence ends the session.